Over 1.9 billion pages, with about 50 million more added each day: those are the numbers given for the web index behind one of the plugins in the Claude marketplace. They come from the plugin's own listing, which describes the index as independently built. The index belongs to Lyrenth, whose plugin converts any public URL into stripped-down Markdown.